# Lecture Notes: One Wrapper, Three Destinations for `JsonValue` in Java

In the Anthropic Java SDK, raw JSON enters a Claude API request as a `com.anthropic.core.JsonValue`. These notes cover how to make one and where it can go.

**Construction.** `JsonValue.from(...)` is the simplest route. Primitives (`null`, `true`, `42`, `"Hello World!"`) map directly. `List.of("Hello", "World")` becomes `["Hello", "World"]`, and `Map.of("a", 1, "b", 2)` becomes `{ "a": 1, "b": 2 }`. Nesting is arbitrary: `Map.of("a", List.of(1, 2), "b", List.of(3, 4))` yields `{ "a": [1, 2], "b": [3, 4] }`.

**Destinations.** The request below, for illustration, uses all three:

```java
Metadata metadata = Metadata.builder()
    .putAdditionalProperty("secretProperty", JsonValue.from("42"))      // 3
    .build();

MessageCreateParams params = MessageCreateParams.builder()
    .maxTokens(1024L)
    .addUserMessage("Hello, Claude")
    .model(Model.CLAUDE_OPUS_5_6)
    .stopSequences(JsonValue.from("STOP"))                              // 1
    .putAdditionalBodyProperty("secretProperty", JsonValue.from("42"))  // 2
    .metadata(metadata)
    .build();
```

1. *A documented parameter with an unusual value.* The `JsonValue` goes to the parameter's own builder method when the value is undocumented or unsupported by the SDK. Here a string stands in for the documented list. On a Messages request, `model`, `maxTokens`, and a non-null `thinking` value are excluded from this technique.
2. *An undocumented top-level body property.* `putAdditionalBodyProperty()` takes the name and a `JsonValue`.
3. *An undocumented property on a nested class.* The nested builder, here for `com.anthropic.models.messages.Metadata`, offers `putAdditionalProperty()`. Calling `_additionalProperties()` on the built `metadata` reads it back.

**Where it isn't used.** Undocumented headers and query parameters are plain strings, as in `.putAdditionalHeader("Secret-Header", "42")` and `.putAdditionalQueryParam("secret_query_param", "42")`.

**Security rule.** Every `putAdditional` method, top-level or nested, takes trusted input data only.